The RTMS media-types reference in the partner-built Zoom plugin for Claude gives a rule for choosing a Zoom RTMS video codec, based on frame rate. It reads: "Use JPG/PNG when fps <= 5, H.264 when fps > 5". JPG (codec value 5) or PNG (6) therefore suits streams at 5 frames per second or lower, and H.264 (7) is the choice for anything above that.